**Three places a report code can appear**

Report codes are the stable identifiers on findings from marketplace validation in the Plugins API (Claude Enterprise). New ones might be added, and an unfamiliar code is read by its location:

| Location | Meaning |
| --- | --- |
| `manifest_error_code` | The content could not be validated |
| `error_code` in `plugin_errors` | The plugin would be skipped |
| `error_code` on a warning | No reason was found to skip the plugin |

When one plugin has several problems, `error` joins their messages while `error_code` belongs to the first.